**Every key validated, no events received: are you finished?**

Yes, provided that each validation returned `success` and your Messages API requests aren't failing. Those conditions apply key by key: one that had no event delivered for it and that validates with `success` needs nothing further while requests work. Reaching that point takes listing all of your organization's keys and validating them one at a time, which is how you catch up on missed encryption key events in organization webhooks (Claude API, beta).